Claude in Chrome is Anthropic's extension for the Google Chrome browser. It reads the web page that the user is signed in to, then acts on that page by clicking, typing and filling in forms, while the user decides what happens next. Anthropic makes the extension available on all paid Claude plans.